**How do I control which tools my Claude agent is allowed to run?**

*I'm starting with Claude Managed Agents and don't want every tool call firing unchecked. What should I look for?*

The feature is called permission policies. A permission policy decides which tool calls can run, and it covers all three kinds of tools in Claude Managed Agents: the agent toolset (`agent_toolset_20260401`), MCP toolsets that expose an MCP server's tools, and custom tools that your own application executes. You configure policies in the agent's `tools` configuration. Managed Agents is in beta, and the beta header for it is `managed-agents-2026-04-01`. In the Python SDK you create agents under the beta namespace, with `client.beta.agents.create`.